Marking three `tool_result` blocks from a single computer use batch action yields only one effective prompt caching breakpoint, yet it consumes three of the four that a Claude API request may contain. Inside a batch action, for computer use or browser use, markers on the turn's member `tool_use` or `tool_result` blocks are accepted and all apply at the batch's end. Limit each turn to at most one `cache_control` marker.